**`BetaEnvironment`, the return type of Get Environment**

`BetaEnvironment` is the object that the Claude API's beta Get Environment endpoint returns from `GET /v1/environments/{environment_id}`. It is a unified Environment resource, meaning one object type represents cloud environments and self-hosted environments alike. In the sample 200 response, the object has `"type": "environment"` at its top level, and its `config` object has `"type": "cloud"`, which shows the cloud case.